A developer holding a JPEG, PNG, GIF or WebP file who wants Claude to see it has a supported format in hand. The file gets encoded as base64 and placed within the content of the message sent to Claude. The element that holds it there is the image content block. This procedure and format list reflect the Claude documentation as used in the July 2, 2024 Claude Cookbook guide on retrieval augmented generation (RAG).